# How outreach-composer presents a sequence for approval

Outreach-composer is a skill in Anthropic's small-business plugin that writes prospect outreach and follow-up sequences in the business owner's voice. A sequence is a first message plus the follow-ups scheduled behind it. The skill instructs Claude to show the owner the whole sequence before anything is queued, using the layout in `reference/output_template.md`.

Message one appears in full. The later messages appear only as subject lines, each with the angle it takes. The skill's stated reason is that owners want to read the opener closely and skim the shape of what follows.

The format depends on the `Output preference` stored in the owner's `## Business context` block, a rule shared through `shared/artifact-style.md`. Claude is told never to default to a markdown file. The default is a visual artifact: an HTML page in the house style with one card per prospect or sequence, where every message is a copy block that can be copied and sent by hand. A "best for skill" preference gets the same artifact.

Owners who prefer docx, md, notion or canva receive the same content as a DOCX or markdown file, a Notion page (named destination, never overwriting), or a Canva Doc (a new design each run, named with the date, tables turned into lists). The last two are created through their connectors. When Notion or Canva is not connected, Claude is to fall back to the visual artifact and say why. The recap and the approval question always stay in chat.

The output template is one of five reference files. The others are `shared/voice-profile.md` (the owner's voice, shared by every skill that writes in their name), `reference/sequence_patterns.md` (structure and cadence by scenario), `reference/slop_test.md` (a checklist that catches machine-written copy) and `reference/gotchas.md` (failure modes that get owners to stop using the skill).